Step 3 of the Token + Scope Playbook, "Confirm Scopes Match the Endpoint", explains how to fix a Zoom REST API error that reports missing scopes. Two actions are required. The developer first enables the scopes for the app in Marketplace and then obtains a new token, because tokens won't gain scopes retroactively. The playbook is a troubleshooting file in the partner-built Zoom plugin in Anthropic's knowledge-work-plugins repository.